Testers of a voice assistant for delivery drivers report dead air. Claude begins a streamed answer about traffic on a bridge, then nothing arrives for a moment, and the app's watchdog decides that the connection has dropped and restarts the request.

The silence is expected. When a Claude Messages API response is streamed and Claude uses the web search tool to fetch live web content, the search events travel in the stream, and the stream pauses while the search runs. The order is:

1. A `server_tool_use` block named `web_search` starts.
2. The search query streams in.
3. The stream pauses while the search runs.
4. A `web_search_tool_result` block brings the results.

Since the gap sits between the query and the results, the app can recognize it. After the query has streamed, it can say "checking now" and let the watchdog wait for the result block.